# Decision Guide: Which Data Path Starts the Model?

In Task 2 of the initiating-coverage skill, found in the equity-research vertical plugin of Anthropic's anthropics/financial-services repository, Claude extracts historical financials and builds a comprehensive Excel model with projections and scenarios. How it begins depends on the data available.

**Has the user already supplied extracted historicals?**
Check that the file contains 3-5 years of income statement, cash flow and balance sheet data, and that the data is clean and ready to use. If the historicals are already extracted, Claude skips Step 1, the extraction step.

**Is the company public?**
The required inputs are the latest 10-K and recent 10-Qs from SEC EDGAR. Claude downloads the most recent 10-K, the annual report, and turns to Item 8, titled Financial Statements and Supplementary Data.

**Is the company private?**
Claude collects what exists: financial statements if available, press releases that give revenue figures, funding announcements, and industry estimates or data on comparable companies. From these it builds a simplified historical file with estimated revenue where available, estimated margins (borrowed from comparables if needed), and key ratios and metrics. All assumptions and sources must be documented.

**Is the Task 1 company research finished?**
That research is optional. It adds business context, but the model does not depend on it.

**Does none of the data paths check out?**
The skill's instruction for a failed input verification is to stop. Claude obtains access to financial statements, a 10-K or its equivalent, before proceeding with the model.